Two fixable SSH server problems can block a Claude Desktop session in a Docker container reached by `ProxyCommand`. A missing `/run/sshd` shows up as `Missing privilege separation directory: /run/sshd` and is solved by creating that folder in the container. For `no hostkeys available` in a container that has host keys, put `-u root` after `exec` in your `~/.ssh/config` entry and in the test command. This test, with your own names for machine and container, reveals both:

```bash
ssh build.example.com docker exec devbox /usr/sbin/sshd -t
```

Run it when `ssh` reports `Connection closed by UNKNOWN port 65535`.